**Q: Am I right that Meko has a separate set of tools for conversations, apart from its memory tools?**

Yes. The Meko plugin in the Claude marketplace lists six tools whose names begin with `conversation_`, distinct from its `memory_` tools:

- `conversation_create`
- `conversation_add_message`
- `conversation_get`
- `conversation_list`
- `conversation_update`
- `conversation_delete`

Conversations are one of the three kinds of shared context that Meko stores, the others being agent memory and knowledge base documents. The two areas are connected, since Meko saves AI conversations and extracts facts from them into searchable memory.